A code reviewer at a fishing-gear marketplace is handed a list of headers that a teammate wants attached to every call reaching their prompt-vetting server: `X-Anthropic-Env`, `webhook-owner`, `Content-Tag`, `api_token` and `shop-token`.

These would be **Custom request headers** for Inference hooks, the Claude Enterprise feature that asks an AI security server for allow or deny verdicts. Names must use standard HTTP token characters, with `-` rather than `_`, and must avoid reserved names:

* request-framing headers such as `Content-*` and `Host`
* proxy and cookie headers
* client-address headers such as `X-Forwarded-*`
* the `webhook-*` signature headers
* the `X-Anthropic-*` prefix

The first three names on the list collide with reserved patterns and need new ones. `api_token` has an underscore and should become `api-token`. Only `shop-token` is fine as written.